**My parser only handles text blocks. What else appears in exported chat messages?**

*I believed the Compliance API returned just what the user and Claude wrote.*

Expect tool activity as well. The Compliance API chat endpoints for Claude Enterprise return chats in the unified Claude experience like any other chat, and one that continues in a session in the cloud comes back as a single chat. The work Claude does there shows up in each message's `content` as two block types:

- `tool_use` carries the tool's `name` and `input`.
- `tool_result` carries the tool's output, and its `tool_use_id` matches it to the call.

A `tool_result` block can also hold connector text kept in a file. Some documented exceptions are not returned in chat messages, so don't assume that every step is present.